Client ID Metadata Documents, JSON client metadata hosted at an HTTPS URL that serves as the client identifier, target the "no pre-existing relationship" case in SEP-991, the Model Context Protocol (MCP) proposal created 2025-07-07. In that case a user wants to connect a client to a server they discovered, the client developer has never heard of the server, the server operator has never heard of the client, and trust must be established without prior coordination. Where a relationship already exists, SEP-991 calls pre-registration the optimal solution.